*Where does 325 seconds come from? One of my tools hits that ceiling in Claude Managed Agents with async tools, while another custom tool took far longer without trouble.*

The difference is probably who runs each tool. In the Managed Agents beta (header `managed-agents-2026-04-01`), the latest SDK version applies a 325-second limit to tools that `EnvironmentWorker` or the session tool runner runs, other than `bash` and MCP tools, which have their own limits.

When your own code answers a custom tool call without either helper, that call has no time limit of its own. That would explain the slower tool. Check your SDK version as well, because the 325-second figure is stated for the latest one.